After adding sample calls to the tools of a moving-company quote bot, a developer notices that prompt token counts have risen, even for one-line customer questions. She wants to estimate how much the samples contribute before adding more.

Those samples are `input_examples`, the field on a Claude API tool definition that shows Claude how to call the tool, and they add to prompt tokens. An example with a few flat values costs about 100 tokens, and one with nested objects costs about 200:

```json
"input_examples": [
  {"from_city": "Leeds", "to_city": "York"},
  {"from_city": "Leeds", "to_city": "York", "inventory": {"boxes": 20, "piano": true}}
]
```

This pair comes to roughly 300 tokens. Her bot has four flat examples and two nested ones, or about 800 tokens in total. She keeps those showing a distinct format or optional parameter and removes near-duplicates.